Two tickets reach Kofi, a desktop support technician, on the same afternoon. One colleague says Claude can work on the email in front of her but cannot search her inbox. Another says Claude cannot search, cannot read an attached spreadsheet, and cannot edit the reply he has open.

With Claude for Outlook, these two patterns point to different causes. When only the features that look beyond the open email fail, such as triage, search, and free/busy lookups, mailbox access may not be approved yet. That describes the first ticket.

The second ticket adds unreadable attachments and an open draft that cannot be changed, so Kofi checks three other things: Chrome or Microsoft Edge at version 137 or earlier in Outlook on the web, the Microsoft Edge WebView2 Runtime at version 137 or earlier in Outlook on Windows, and a content blocker such as an ad blocker.